# Briefing: Grok Build on Claude Marketplace

**What it is.** Claude Marketplace carries Grok Build under the tag "AI Coding Platform | Powered by Claude". The product is meant for human teams and agents that build software jointly. Its listing describes the work in one sentence: "Plan in shared projects, scale with cloud agents, and ship securely to production."

**How it is pitched.** The listing opens by inviting customers to build their "AI software factory" with Grok Build. It also calls the platform one "trusted by the world's most demanding engineering organizations". That phrase is the listing's own claim about the product's customers.

**How it chooses models.** Under the heading "The right tool for the job", the listing says that every request is sent to the best model for the task at hand. The routing, as described there, balances two considerations: intelligence and cost. The choice is made for each request.

**How to buy it.** Grok Build is available through Claude Marketplace. A customer that has an Anthropic commitment can put a portion of that commitment toward the purchase, on the condition that the customer is eligible. Two limits are built into that wording: the option applies only to eligible customers, and it concerns a portion of the commitment. To find the right path for an organization, the listing directs buyers to contact the team.